**Q: I use Claude's memory every day. I assumed incognito mode only stops new things from being remembered, and that Claude still draws on what it already remembers about me. Correct?**

Only half of that is right, because incognito mode blocks memory in both directions. If you use Claude's memory, starting an incognito chat (a temporary conversation that isn't saved to your chat history) doesn't use the memory Claude already has. What you say there is also left out of future memory entries. Expect to supply background yourself when the conversation depends on it. Profile information is treated differently from memory: Claude can still access your custom styles and personal preferences in an incognito chat.